# How to answer the renamed-folder prompt in Claude Desktop

When a folder connected to a cloud session is renamed or moved, Claude Desktop on macOS 14 or later can ask whether to keep it connected. The prompt is in version 6.6395.0 or later for sessions that Anthropic hosts, and in a newer version for sessions on an organization's own servers.

1. **Read both locations.** The new location is listed first and the old location second. Check each one before you answer.
2. **Confirm who made the change.** Claude is able to rename and move folders inside the folders you connect. If you didn't make the change yourself and didn't ask Claude to make it, click **Not now**.
3. **Click Keep connected to continue with the folder.** Claude can then read and modify files at the new location and run commands that access it. This applies only to the session that tried to use the folder. Permission to delete files doesn't carry over. Other sessions that use the folder stay as they were, and each asks separately.
4. **Click Not now to decline.** The session won't use the folder until you connect it again. After you restart Claude Desktop, it can ask once more.

## Keyboard and timing

The answer comes from clicking a button. Return has no effect on this prompt, and Escape counts as **Not now**. You have 10 minutes to respond. After that the prompt closes and the session remains without the folder.